# Scenario: two teams share one cluster and one Claude API federation issuer

The search team and the reports team run in the same production Kubernetes cluster, and both call the Claude API through Workload Identity Federation. The cluster is registered once as a federation issuer (`fdis_...`). One issuer may have many federation rules (`fdrl_...`), whether per team, namespace or permission level, so each team gets its own.

Every rule has three parts. *Match* holds the conditions for the incoming JWT, *target* is the service account the JWT maps to, and *authorization* is the OAuth `scope` and lifetime of the minted token.

| Part | Search rule | Reports rule |
|---|---|---|
| Match: `subject_prefix` | `system:serviceaccount:search:*` | `system:serviceaccount:reports:builder` |
| Target | Search service account | Reports service account |
| `scope` | `workspace:developer` | `workspace:developer` |
| `token_lifetime_seconds` | 3,600 | 600 |

The trailing `*` makes the search rule a prefix match, covering every subject that begins with `system:serviceaccount:search:`. The reports value has no `*`, so only that exact subject matches. If either team later needs complex logic, a Common Expression Language (CEL) `condition` can express it.

Both rules keep the default scope, `workspace:developer`, which grants the same access as a workspace API key. Search keeps the default lifetime of 3,600 seconds, while reports chooses 600 from the permitted range of 60 to 86,400. The scope is not always editable: some products lock it when a rule is created from their flow, as the MCP tunnels create-tunnel modal does with `workspace:manage_tunnels`.

Suppose a reports pod is deployed with the search rule's ID by mistake. Anthropic evaluates the rule whose ID the client sends in the exchange request, so the JWT is tested against the search criteria and is not accepted. Anthropic does not look for the reports rule, because no implicit rule search exists.